**Two negative checks for a freshly linked customer?**

*QA here. The happy path works. What should fail, and with which status?*

Linked billing (part of Claude Platform OAuth, a Beta Service) gives each linked customer an OAuth access token that can bill only them. Two requests should be refused:

1. Use the customer's access token on a request that names a different one of your user profiles. The expected response is `400 invalid_request_error`.
2. Refresh the customer's tokens, wait a few minutes, then send a request with the access token you held before the refresh. The expected response is `401 authentication_error`.

Build the wait into the second check. The earlier access token stops working within a few minutes of the refresh, so an immediate request may not be rejected yet.